An agent that runs a search tool and then a calculator tool has a gap between the two calls. On May 22, 2025, the Claude API gained a beta feature that let Claude think during such gaps between tool calls. Anthropic named it interleaved thinking, and enabling it at launch took the beta header `interleaved-thinking-2025-05-14`.